**Q: I'm new to Claude Managed Agents and keep mixing up "agent" and "deployment." Aren't they two words for one thing?**

They are different. In Claude Managed Agents (a beta in the Claude API), a deployment is a configured instance of an agent. It takes the agent and ties it to everything required for the agent to run autonomously, which means four things:

- an environment
- credentials
- initial events
- a schedule, which is optional

Picture a deployment named "Daily order report." It points to a specific agent and an environment, carries an initial user message asking for yesterday's orders to be compiled into a report, and has a schedule that fires on weekday mornings. The agent is one ingredient, and the deployment is the bundle that surrounds it.